# Troubleshooting the rewind menu in Claude Code

The rewind menu, opened with `/rewind`, returns a Claude Code session to a checkpoint, which is a restore point for the files Claude edits.

**Pressing `Esc` twice erased my draft and no menu appeared.**
Outside vim mode, double `Esc` opens the menu only when the prompt input is empty; with text present, it clears the text. The draft was saved to input history, so press `Up` to recall it once you finish in the menu. In vim mode, press `Esc` twice from NORMAL mode.

**The rewind failed with `No files were restored`.**
The checkpoint's file snapshots may be gone. The retention sweep, Claude Code's age-based cleanup, deletes a session's snapshots by default about 30 days after the session last saved one. Set `cleanupPeriodDays` to hold on to snapshots longer.

**Messages I rewound past are back.**
This can happen if you exit before sending your next prompt. Run `/rewind` in the session, select the prompt you had rewound to, and choose **Restore conversation**. Then send Claude a prompt before you exit. Any files you restored remain as the rewind left them.

**I ran `/clear` and want the earlier conversation.**
Look at the top of the rewind menu for `/resume <session-id> (previous session)`. Selecting it resumes the conversation that was active before `/clear` ran. The entry is shown only when `/clear` was run in the same Claude Code process, and it lasts until you exit Claude Code or resume a different session.